**What do I create in HubSpot for Claude Tag, and with which permissions?**

*Need a HubSpot credential for the Claude Tag connector. What kind, what scopes?*

Create a private app in HubSpot and select the read scopes you need. For the Claude Tag HubSpot connector, these three are typical:

```text
crm.objects.contacts.read
crm.objects.companies.read
crm.objects.deals.read
```

Treat the list as the usual choice and pick according to what Claude should read. The private app's token then goes into the "Claude's private app token" field when you add the connector in Claude Tag. HubSpot publishes its own guide to creating the credential at https://developers.hubspot.com/docs/apps/legacy-apps/private-apps/overview.